**Why a remote Code session stayed behind after moving to Claude Enterprise**

Sessions in which a user picked up an earlier conversation on a remote host with `/resume`, and forks of those sessions, never migrate when Claude Desktop moves from a cloud provider to Claude Enterprise. On a Mac, the same holds for sessions in host folders under `/home`. Other remote sessions migrate only when local Claude Code trusts the corresponding folder in the user's home folder, such as `~/work/repo` for the host path `/home/alice/work/repo`, and they arrive as local sessions. Those left out remain on the host and in the Claude (third-party) data. These rules govern Code sessions on SSH hosts.